**Which number should my upload validator compare to 5 MB?**

*I'm adding a size check before sending photos to Claude on Amazon Bedrock (bedrock-runtime). I planned to read the file size and reject anything over 5 MB. Good enough?*

That checks the wrong quantity. The 5 MB per-image limit for Claude vision applies to the base64-encoded image, so encode first and measure the result, the string that goes in the source's `data` key. The rule is identical on Amazon Bedrock and Amazon Bedrock (bedrock-runtime).

Passing the per-image check doesn't settle everything, since both platforms also have a lower total request size, which matters when one request carries several photos. Switching to a URL or a Files API `file_id` is no workaround, because these platforms take only base64 sources.